`client.Organization.RBACGroups.Members` manages the membership of an RBAC (role-based access control) group in the Anthropic Go SDK. Its `List` method takes the group ID and an `anthropic.OrganizationRBACGroupMemberListParams` query, calls GET `/v1/organizations/rbac_groups/{rbac_group_id}/members`, and returns a `*pagination.PageCursor[anthropic.RBACGroupMember]`. Its `Add` method takes the group ID and an `anthropic.OrganizationRBACGroupMemberAddParams` body, POSTs to that same path, and returns `*anthropic.RBACGroupMember`.

```go
client.Organization.RBACGroups.Members.List(ctx context.Context, rbacGroupID string, query anthropic.OrganizationRBACGroupMemberListParams) (*pagination.PageCursor[anthropic.RBACGroupMember], error)

client.Organization.RBACGroups.Members.Add(ctx context.Context, rbacGroupID string, body anthropic.OrganizationRBACGroupMemberAddParams) (*anthropic.RBACGroupMember, error)
```